**Q: We've been on `code_execution_20250825` for a while. What do we gain by moving to `code_execution_20260120`?**

In the Claude beta Messages API, version `code_execution_20260120` of the code execution tool (`BetaCodeExecutionTool20260120`) adds REPL state persistence to `code_execution_20250825`. That means the Python interpreter's state, such as variable bindings, persists across requests.

Two conditions come with it. REPL state persistence applies with programmatic tool calling, and the state carries over between requests that reuse the container. Under those conditions, a variable bound during one request is still available in a later one. Anthropic's code execution tool guide explains what each tool version adds.